Not every failed request to the Plugins API for Claude Enterprise is a rejection; some only report processing still under way. If an upload's files are already saved while members cannot yet be given the plugin's skills, the response is a `503` carrying `registration_pending`. If a version's `content_scan` is still in the `processing` state, the request should be sent again after the scan ends, and the response that says so is a `409` carrying `scan_pending`.